**Two calls to `client.beta.messages.create` that pin MCP tools**

In the Python SDK, this method runs twice to pin a Model Context Protocol (MCP) server's tool list (beta) for the Messages API's MCP connector. The first call uses an unpinned toolset and yields an `mcp_tool_listing` block. The second copies that block's tools into the toolset.

```python
import anthropic

client = anthropic.Anthropic()
mcp_servers = [{
    "type": "url",
    "url": "https://example-server.modelcontextprotocol.io/sse",
    "name": "example-mcp",
    "authorization_token": "YOUR_TOKEN",
}]
messages = [{"role": "user", "content": "List your tools."}]

first = client.beta.messages.create(
    model="claude-opus-5-6",
    max_tokens=1024,
    betas=["mcp-client-2026-09-15"],
    mcp_servers=mcp_servers,
    tools=[{"type": "mcp_toolset", "mcp_server_name": "example-mcp"}],
    messages=messages,
)
listing = next(block for block in first.content if block.type == "mcp_tool_listing")

second = client.beta.messages.create(
    model="claude-opus-5-6",
    max_tokens=1024,
    betas=["mcp-client-2026-09-15"],
    mcp_servers=mcp_servers,
    tools=[{
        "type": "mcp_toolset",
        "mcp_server_name": "example-mcp",
        "tools": [
            {
                "name": tool.name,
                "description": tool.description,
                "input_schema": tool.input_schema,
            }
            for tool in listing.tools
        ],
    }],
    messages=messages,
)
```